Code review on a trivia-night question generator turned up forty lines of hand-written JSON mapping. The author had switched a Claude call to the form that exposes HTTP details so she could record the status code, and she believed the typed Java object was lost as a result.

The typed object is still one call away. In the Anthropic Java SDK, `withRawResponse()` makes a method return an `HttpResponseFor` object that carries the status code, headers and raw body. Calling `parse()` on that object deserializes the response into an instance of the Java class, here a `Message`. A single request supplies both, and the mapping code can be deleted.

```java
import com.anthropic.core.http.HttpResponseFor;
import com.anthropic.models.messages.Message;

HttpResponseFor<Message> message = client.messages().withRawResponse().create(params);
int statusCode = message.statusCode();
Message parsedMessage = message.parse();
```